"Do not browse the internet" is the first line of the prompt for an agent that tidies a funeral-home directory's codebase. The developer would rather switch the browsing tools off than ask politely.

The agent toolset in Claude Managed Agents, `agent_toolset_20260401`, does this in configuration. `default_config` sets the baseline for the tools, and `configs` entries adjust individual tools by name. A GitHub agent running `claude-opus-5-6`, in the Python SDK:

```python
agent = client.beta.agents.create(
    name="GitHub Agent",
    model="claude-opus-5-6",
    tools=[{
        "type": "agent_toolset_20260401",
        "default_config": {"enabled": True, "permission_policy": {"type": "auto"}},
        "configs": [
            {"name": "web_fetch", "enabled": False},
            {"name": "web_search", "enabled": False},
        ],
    }],
)
```

The default enables the tools with the `auto` permission policy, and the two `configs` entries disable `web_fetch` and `web_search`. Keep those two off unless the job needs the web.